An organization that wants to refine its allow and deny policy on real usage, before denials start stopping requests, can have Claude Enterprise Inference hooks collect verdicts without acting on them. The AI security server gets the same selected checks and answers the same way as under enforcement. Requests still go on to the model after a denial, and also when the server is unreachable. This state, which works on live traffic, is called shadow mode.